To be safe, Arjun listed every beta value he had come across in the saved requests for his marathon-training agent. Now the request that saves a runner's pace goals, `POST /v1/memory_stores/{memory_store_id}/memories`, comes back from the Claude API with status 400.

The extra caution is a likely cause. That endpoint belongs to memory stores, the beta Claude Managed Agents feature that keeps information across sessions. On the Claude API, a memory store call can't carry `agent-memory-2026-07-22` and `managed-agents-2026-04-01` together, and the pair produces a 400 error.

Arjun fixes it by substitution: on memory store calls, `agent-memory-2026-07-22` takes the place of `managed-agents-2026-04-01`. He keeps `managed-agents-2026-04-01` for session endpoints, which include attaching a memory store to a session.